Some control problems found in SOX testing are important enough to merit the attention of those responsible for oversight, yet fall below the severity of a material weakness. This may be true of one deficiency alone or of a combination of deficiencies. In the sox-testing skill of the finance plugin, published in Anthropic's knowledge-work-plugins GitHub repository, Claude classifies such a case as a Significant Deficiency during step 6, Document Control Assessment. The skill states that it does not provide audit or legal advice.